**`error.details.error_code` and the 400 errors of Update Bundle Domain**

`error.details.error_code` is the response field where Update Bundle Domain, the Claude API's beta endpoint for changing a Claude Tag Bundle's network rule, puts its specific error codes. The endpoint can return the general HTTP errors as well. Seven codes come with HTTP status 400:

- `bundle_attachment_not_supported`
- `bundle_on_call`
- `cmek_not_ruled_out`
- `cmek_operation_unsupported`
- `credential_host_restricted`
- `domain_limit_exceeded`
- `domain_read_only`